**The `--google-cloud-*` flags and which ones switch the `ant` CLI over**

Four `--google-cloud-*` flags pass Claude Models on Google Cloud (Anthropic managed) settings to the `ant` CLI:

- `--google-cloud-project` sets the project ID.
- `--google-cloud-workspace-id` sets the workspace ID.
- `--google-cloud-location` sets the location.
- `--google-cloud-base-url` sets the base URL.

The CLI uses the Google Cloud offering when the project, workspace ID or location is set. The base URL doesn't trigger it, the `GOOGLE_CLOUD_PROJECT` variable doesn't either, and combining those two still isn't enough.